**Reply to a product manager: do our outside users disqualify us from EFS?**

You asked whether our two public products rule us out of Enterprise Frontier Safeguards (EFS), the beta program from Anthropic that we plan to apply for on Claude Platform. They don't. A company can apply even when people outside it use something it built on Claude. What changes from product to product is how far the application reaches.

Start with the baseline. Only a company that Anthropic has approved can turn EFS on, and EFS is for the organization's own internal use unless Anthropic also approves the company to offer it to customers. Our internal use is therefore covered by the application in any case.

For each public product, the test is whether it is a *promptable offering*, meaning that outside people prompt the model and get open-ended responses back.

Take the invoice sorter. Customers upload a file and see a category label, and they never write a prompt. It is not a promptable offering, so the application covers it alongside our internal use. When we set up EFS there, we use one user profile for the whole application.

The writing assistant is the opposite case. Customers type whatever they like and Claude answers freely, which makes it a promptable offering, and the application leaves it out. Each customer of that product has to apply for EFS or apply for Legacy zero data retention (Legacy ZDR). The one exception is if Anthropic lets us check customer eligibility ourselves.

Please send me a list of any other Claude-based products with outside users, and note for each one whether those users can prompt the model and receive open-ended responses.